**Keeping tracked changes easy to review**

Tracked changes that repeat unchanged wording are harder to review and look unprofessional, according to Anthropic's docx skill in the claude-agent-sdk-demos repository. To avoid that, Claude is instructed to split a replacement as [unchanged text] + [deletion] + [insertion] + [unchanged text], so that only the words that differ carry a deletion or insertion mark in the Word file. The skill titles this rule "Minimal, Precise Edits".